**`mcp__.*__write.*` matcher (Claude Code hooks)**

`mcp__.*__write.*` matches any tool whose name begins with `write`, whichever MCP server provides it. In the settings below, a `PreToolUse` group with that matcher runs a validation script on MCP write operations. A second group, `mcp__memory__.*`, appends a log line for each operation of the memory server.

```json
{
  "hooks": {
    "PreToolUse": [
      {
        "matcher": "mcp__memory__.*",
        "hooks": [
          {
            "type": "command",
            "command": "echo 'Memory operation initiated' >> ~/mcp-operations.log"
          }
        ]
      },
      {
        "matcher": "mcp__.*__write.*",
        "hooks": [
          {
            "type": "command",
            "command": "/home/user/scripts/validate-mcp-write.py"
          }
        ]
      }
    ]
  }
}
```